# Decision guide: the ip-legal portfolio skill, an IP management system, or both

The `/ip-legal:portfolio` skill, part of the ip-legal plugin in Anthropic's claude-for-legal repository, keeps a register of IP assets and computes their deadlines. These cases show where it fits.

**You manage several hundred assets.** The skill does not replace an IP management system at that scale. Anaqua, CPA Global, Clarivate, Alt Legal and similar systems have direct registry feeds, deadline automation and annuity payment services.

**Your portfolio is smaller.** This is one of the two uses that the skill names as its best fit.

**You already have a system of record.** The other named use is as a lightweight layer that surfaces what that system shows. With Anaqua, CPA Global or a similar system connected, `/ip-legal:portfolio --update` directs Claude to pull the latest docket and reconcile. Mismatches are flagged and resolved in favor of the system of record, the register is changed to agree, and entries found only in the register are surfaced.

**You want recurring alerts.** The plugin's `ip-renewal-watcher` agent runs the skill on a schedule, weekly by default, and posts the deadline report (Mode 2) to the channel named in CLAUDE.md → Renewal alerts. Items in grace or lapsed, marked 🔴, are posted immediately whatever the schedule says.

**You need an authoritative date or status.** Go to the registry. The skill calculates from the dates supplied to it and checks nothing against USPTO TSDR, WIPO or any other registry. In its own words, "The register is a working copy; the registry is the source of truth." It does not read office records either, so a §8 declaration listed as "filed" still needs its acceptance confirmed through TSDR or the IP management system.